# Pull request description: replace `completions.create` in the trivia command

**Why this change is needed**

We are moving to the `anthropic` Python SDK 1.x, which drops Text Completions, the prompt-string API served at `/v1/complete`. The method `client.completions.create()`, the `Completion` types and the constants `anthropic.HUMAN_PROMPT` and `anthropic.AI_PROMPT` are all gone. The same holds on `AnthropicBedrock`, so switching clients would not preserve the old call.

**Why it is a separate PR**

This is a breaking change, and of all the edits in the 0.x to 1.x upgrade it is the only one that is not mechanical. It deserves its own review.

**Before**

```python
from anthropic import AI_PROMPT, HUMAN_PROMPT

completion = client.completions.create(
    model="claude-2.1",
    max_tokens_to_sample=256,
    prompt=f"{HUMAN_PROMPT} {question}{AI_PROMPT}",
)
return completion.completion
```

**After**

```python
message = client.messages.create(
    model="claude-opus-5-6",
    max_tokens=256,
    messages=[{"role": "user", "content": question}],
)
return "".join(block.text for block in message.content if block.type == "text")
```

**What reviewers should check**

- The prompt held a single turn, so it is now one `user` entry in `messages`, and the import of the two constants is deleted.
- The limit keeps its value of 256 under a new name: `max_tokens_to_sample=` is `max_tokens=` in the Messages API. This call sets no `stop_sequences=`; that parameter would have carried over with the same name.
- The reply no longer arrives as `completion.completion`. It is rebuilt by joining the text blocks in `message.content`.
- Nothing here streams. A call with `stream=True` would have moved to `client.messages.stream(...)` and its `text_stream`.

**Please note the model change.** `claude-2.1` is retired and returns a 404 whatever SDK version is installed, so the call now uses `claude-opus-5-6`. The prompt should be validated against the new model.